Traces that the Anthropic Go SDK produces through OpenTelemetry have a content mode, and a developer selects it while constructing the client. The mode is named by a constant, one of which is `option.OpenTelemetryContentModeContent`. That constant is wrapped in `option.WithOpenTelemetryTracesContentMode` and listed among the arguments of `anthropic.NewClient`, where it can sit beside the option for the tracer provider (the object that creates spans).

```go
client := anthropic.NewClient(
    option.WithTracerProvider(provider),
    option.WithOpenTelemetryTracesContentMode(option.OpenTelemetryContentModeContent),
)
```